**Q: I've built an MCP server and want it listed in the MCP Registry. Is there a tool for that, or do I call an API by hand?**

Use `mcp-publisher`, the official command-line tool for publishing to the MCP Registry. It sends your server's metadata, kept in a `server.json` file, to the Registry. The Registry hosts only metadata and no artifacts, so a package-based server has to be published to its package host (npm, for an npm package) first.

Two installation routes exist. One is a pre-built binary, downloaded from the releases of the `modelcontextprotocol/registry` GitHub repository, with builds for macOS, Linux and Windows. The other is Homebrew, with `brew install mcp-publisher`. The MCP Registry is currently in preview, so breaking changes or data resets may occur before general availability.